**Security review in layers and by technology stack**

A Go microservice, a Python Flask app and a Node.js application do not share the same security considerations, so vulnerability detection should fit the stack in use. Review can also run in layers: compliance checking against internal policies, architectural review for security patterns, and static analysis for common vulnerabilities. Anthropic says organizations can have an agentic coding tool do both kinds of work. Its guide "Scaling agentic coding across your organization" calls them context-aware vulnerability detection and multi-layered security analysis, and the reviewer it describes is Claude Code.